SEP-990, a Model Context Protocol (MCP) proposal created on 2025-06-04 for authorization under an enterprise identity provider, ends its flow with a loop. Once the MCP authorization server has issued an MCP access token, the MCP client calls the MCP API on the MCP resource server with that token and gets back an MCP response with data, and it repeats this exchange. The flow shows the design as accepted; the current MCP specification and changelog are authoritative.